**Higher accuracy in exchange for more cost and slower responses**

When an application built on Claude with Amazon Bedrock becomes more accurate on complex tasks but also slower and more expensive, that pattern matches the effects of extended thinking. The bill rises because every token Claude spends on reasoning is charged. Responses take longer because the model works through the problem before writing its final text. What the developer receives for the added spend and delay is improved accuracy on difficult work, which is the purpose of the extended thinking feature.